# How to run the Chat SDK × Claude Managed Agents quickstart locally

The quickstart in `managed-agents/chat-sdk` of the `anthropics/claude-quickstarts` repository puts a research analyst in a browser chat window. Vercel's Chat SDK provides the chat surface, and one Claude Managed Agents session per conversation does the research. You need Node 22.9 or later and `@anthropic-ai/sdk` 1.0 or later, both of which `package.json` already declares.

**1. Create the environment file and add Anthropic auth.**

```
cp .env.example .env
```

Either uncomment and fill in `ANTHROPIC_API_KEY`, or run `ant auth login` once and leave the key out, because the SDK discovers CLI credentials. Token previews, which stream a reply as it is written, are part of the 2026-07-01 Managed Agents update, so use an organization that has it.

**2. Install dependencies and run setup.**

```
npm install
npm run setup
```

Copy the printed `CLAUDE_AGENT_ID` and `CLAUDE_ENVIRONMENT_ID` into `.env`.

**3. Start the server.**

```
npm run dev
```

Open `http://localhost:3000`, choose **New chat** and ask for a brief on any topic.

**4. Check what comes back.** An acknowledgment should arrive within seconds. The activity feed then fills with searches for one to three minutes, and the brief types itself out. The turn closes with a collapsed tool-call trace and a **Brief ready** card showing the turn's stats and a link to the session trace.

**5. Restart and reload.** The sidebar and every transcript return, since the state lives in the sessions API rather than in the server. One case behaves differently: if a turn is in flight during the restart, its held response dies with the process and the browser shows a network error. The session completes that turn server-side anyway, and the replies appear once you reopen the chat from the sidebar.